**I'm about to ship my Zoom Video SDK iOS app. I assume I shouldn't just trust the API names written in the Zoom plugin's skill docs without checking them first?**

Correct. The Video SDK iOS preflight runbook in the partner-built Zoom plugin, part of Anthropic's knowledge-work-plugins repository, gives this warning itself: "SDK/API names can drift by version; validate current names against docs/raw-docs before release." A name that matched one SDK version may differ in another, so confirm it before you release. The runbook points to the official docs at https://developers.zoom.us/docs/video-sdk/ios/ and https://marketplacefront.zoom.us/sdk/custom/ios/annotated.html, and to raw docs under `tools/zoom-crawler/raw-docs/developers.zoom.us/docs/video-sdk/ios/` and `tools/zoom-crawler/raw-docs/marketplacefront.zoom.us/sdk/video-sdk/ios/`.